**Q: I need to analyze a dozen unrelated files and produce one summary. Is that a reasonable job for several agents in Claude Managed Agents?**

It matches a pattern called parallelization. The agent fans independent subtasks out so that they run simultaneously, then synthesizes what comes back. Analyzing separate files is one standard example, and searching multiple sources is another. The condition to check is independence, because the pattern is meant for subtasks that don't rely on one another's results.

More generally, multiagent coordination in Claude Managed Agents (beta) suits complex tasks of two shapes: work that has to cover a variety of surfaces, and work made up of several well-scoped tasks that all contribute to one overall goal. A dozen file analyses feeding a single summary is the second shape.